# Decision guide: retry or repair a Claude Code scheduled task?

Claude Code cloud scheduled tasks (research preview) report run problems as warnings under **History**. Such warnings begin with "The last run" or "This didn't run", and they clear once a later run starts. The wording tells you whether to retry or fix something first.

## Retry, and leave the task alone

- **"This didn't run"**, followed by the run's time and then "You were at the limit for tasks Claude can work on at the same time." or "Your organization was at its limit for tasks Claude can work on at the same time." Nothing in the task needs changing. Click **Run now** later, or let the next run happen.
- **"The last run didn't start because of a problem that's usually temporary."** Click **Run now** or wait for the next run.
- **"The last run failed."** The same two choices apply. This run has no session to open.

## Inspect the environment, then choose

For **"The last run didn't start because its environment couldn't be found or used."**, go to the task's detail page, open the menu beside its name, select **Edit**, and look at the cloud environment selector. A selector reading **Unavailable environment** means the environment was archived or your account no longer has it, so select another and save. With any other reading, either retry using **Run now** or pick a different environment and save.

## Check GitHub

For **"The last run didn't start because its repository or branch wasn't available."**, confirm on GitHub that every repository in the task has the branch the run starts from. Confirm too that your GitHub access covers each repository, and reconnect GitHub if the connection expired.